An endpoint manager runs Windows, macOS and a few Linux machines. He wants Microsoft 365 sign-in in Claude Desktop to go through the operating system every time, never quietly through the browser.

Claude Desktop v1.49585.0 (2026-09-08) added the value `required` to the managed key `microsoftAuthBroker`. With it, sign-in fails instead of falling back to the browser when the OS sign-in broker is unavailable. The broker is WAM on Windows and the Company Portal SSO extension on macOS. The refresh token therefore stays broker-held, and the connector removes the token cache that an earlier browser sign-in left on disk.

Two limits shape his rollout. Linux has no broker, so `required` is not supported there. Earlier releases treat `required` as `disabled`, meaning browser-only sign-in, the opposite of his goal. He deploys it only once every device is on v1.49585.0 or later.